# Worked example: setting up Claude Cowork for recurring reports

Dana, an analyst on a Max plan, uses Claude Cowork to produce reports and keeps hitting her usage limit. Her message box still shows the "Chat" and "Cowork" options.

**Standing preferences.** She wants the same tone and format each time. In **Settings > Cowork** she clicks "Edit" beside **Global instructions**, types "I'm an analyst. Use a concise tone and put findings in tables," and clicks "Save." Every Cowork session now has those instructions.

**Project context.** Her quarterly review files sit in a local folder. When she selects that folder in Cowork on desktop, folder instructions supply context specific to the project. Claude can also revise those instructions by itself during a session.

**A recurring job.** For a weekly summary drawn from her connected apps, she types `/schedule` in a Cowork task. Later she finds the task by clicking "Scheduled" in the left sidebar, where tasks are viewed, created, and managed. It runs in the cloud, so her computer can be asleep and the desktop app closed.

**Usage.** Every step Claude takes uses tokens. A task that runs code, creates files, or works through connected apps and the browser therefore costs more usage than a quick question. Dana changes four habits:

- She asks for the data cleanup, the chart, and the write-up in one task instead of three.
- She opens a new conversation for an unrelated slide deck, so Claude carries no extra context.
- For a single figure, she says she needs only a quick answer and no file or finished deliverable.
- She checks **Settings > Usage** to see where she stands.